**`anthropic-workspace-id` header versus workspace in the URL**

`anthropic-workspace-id` is the header that identifies the workspace in the Claude Platform on AWS example for Retrieve Message Batch results, the call that streams a batch's `.jsonl` output:

```bash
-H "anthropic-workspace-id: $ANTHROPIC_AWS_WORKSPACE_ID"
```

The Google Cloud (Anthropic managed) example omits that header. It writes both the project and the workspace into the URL path, ahead of the batch path:

```text
/v1/projects/$ANTHROPIC_GOOGLE_CLOUD_PROJECT/locations/global/workspaces/$ANTHROPIC_GOOGLE_CLOUD_WORKSPACE_ID/invoke/
```